# Code review: a subagent definition that fails to construct

The change under review defines a subagent with the Python Agent SDK's `AgentDefinition`:

```python
from claude_agent_sdk import AgentDefinition

auditor = AgentDefinition(
    description="Audits dependencies",
    prompt="List outdated dependencies.",
    disallowed_tools=["mcp__*"],
    permission_mode="plan",
    max_turns=10,
)
```

**Blocking: field names.** This raises a `TypeError` at construction. `AgentDefinition` is a dataclass with camelCase fields (`disallowedTools`, `permissionMode`, `maxTurns`), since they map straight onto the wire format shared with the TypeScript SDK. The snake_case spellings `disallowed_tools` and `permission_mode` belong to `ClaudeAgentOptions`.

**Scope of the MCP pattern.** `mcp__*` strips every MCP tool from any server. The author wanted to remove only the `tracker` server's tools, which `mcp__tracker` or `mcp__tracker__*` does.

**Missing server and memory.** The auditor needs the `registry` MCP server. `mcpServers` adds servers to those the agent inherits, and each entry is a server name or an inline `{name: config}` dict. `memory` selects a memory source from `"user"`, `"project"` and `"local"`.

**Run behavior.** `maxTurns` caps the agentic turns before the agent stops, and `background=True` makes it a non-blocking background task when invoked. `initialPrompt` is rightly absent: it is auto-submitted as the first user turn when the agent runs as the main thread agent.

**Effort and permissions.** `effort` accepts a named `EffortLevel` or an integer. `permissionMode` sets the mode for tool execution inside this agent, but the subagent inheritance rules decide when it applies.

```python
auditor = AgentDefinition(
    description="Audits dependencies",
    prompt="List outdated dependencies.",
    disallowedTools=["mcp__tracker__*"],
    mcpServers=["registry"],
    memory="project",
    maxTurns=10,
    background=True,
    effort="medium",
    permissionMode="plan",
)
```